`type`, `url` and `authorization_token` must all appear on a `github_repository` resource in Claude Managed Agents (beta). The first is the literal string `"github_repository"`, the second is the GitHub repository URL, and the third is a GitHub Personal Access Token that has access to the repo. API responses never echo the token back. A minimal entry in Python:

```python
{
    "type": "github_repository",
    "url": "https://github.com/owner/repo",
    "authorization_token": os.environ["GITHUB_TOKEN"],
}
```

`mount_path` and `checkout` are optional additions.